sysVI (System Variational Inference) is the recommended model in three rows of the "When to Use sysVI vs scVI" table in the sysVI reference of the bio-research plugin's scvi-tools skill, from Anthropic's knowledge-work-plugins repository. Those rows are 10x versus Smart-seq2 data, cross-study integration, and atlas-scale integration. The table's remaining three scenarios are assigned to scVI in some form.